**More values your IdP may ask for, in Claude for Government**

**More values your IdP may ask for** is a list shown for SAML single sign-on on the Claude for Government Identity and access page. IdP stands for identity provider, and the list holds the remaining details that some providers request when the application is registered. An **SP metadata URL** also appears alongside these values, but only after the SAML connection has been saved.